**`BetaServiceAccountWorkspaceMember` and its two resources (Anthropic Python SDK, beta)**

`BetaServiceAccountWorkspaceMember` is the type for a service account's membership in a workspace, and two beta resources share it. `client.beta.organization.service_accounts.workspaces` starts from a service account and offers `list`, `add` and `remove`. `client.beta.organization.workspaces.service_accounts` starts from a workspace and offers `retrieve`, `update`, `list`, `add` and `remove`. The methods `retrieve` and `update` exist only on the workspace side.

```python
# client: an SDK client
client.beta.organization.service_accounts.workspaces.list(service_account_id)
client.beta.organization.workspaces.service_accounts.list(workspace_id)
```